Running a poll, opening a whiteboard or handling emoji reactions through the Zoom Meeting SDK is limited to Windows, and so are docs and immersive view, according to the Zoom plugin in the knowledge-work-plugins repository from Anthropic. Starting from `IMeetingService`, polling is reached by `GetMeetingPollingController()` and the whiteboard by `GetMeetingWhiteboardController()`. Immersive view uses `GetMeetingImmersiveController()`, docs use `GetMeetingDocsController()`, and reactions use `GetMeetingEmojiReactionController()`.